Which activity was it, of what type, and for which organization? A Security posture event mapped from the Anthropic Compliance API to Open Cybersecurity Schema Framework (OCSF) 1.6.0 answers with values copied verbatim from the activity. The organization ID that begins with `org_` (`organization_id`) is found in `unmapped.organization_id`. The organization's UUID (`organization_uuid`) is in `metadata.tenant_uid`, the activity's `type` is in `metadata.event_code`, and its `id` is in `metadata.uid`.